# Five misconceptions about recovering a Claude message thread

Message threads (beta, header `message-threads-2026-08-12`) store a Messages API conversation on the server. A create request starts a thread, and continue requests append to it.

**"After a refusal, I can continue with a better-worded message."** With `stop_reason: "refusal"`, the refused turn might already be on the server, and no continue request can take it out. Send a new create request in which that turn is dropped or rephrased.

**"Every refusal is handled that way."** One kind is different. If the refused response holds a `compaction` block, the thing refused was the summary. The API stored nothing, and the refusal recovery above does not apply.

**"The SDK thread helper cleans up every bad response."** The helper, which manages create and continue requests for you, does deal with refusals: it discards the refused turn and opens a new thread on its next turn. Output that doesn't match your schema is another matter, because the helper can keep that response. Inspect its params, and if they end with that `assistant` message, delete it from `messages` before you create the new thread.

**"A dropped stream always calls for resending the same continue request."** Resending is the ordinary remedy, but a request with a strict tool or a JSON output format is an exception. Treat that drop as a schema mismatch: run none of the tool calls, leave the thread, and send a create request that omits the response and ends with your last message.

**"Any kind of compaction works on a thread."** Compaction on demand is unavailable. For compaction at a token threshold, a thread accepts a single form of the `compact_20260112` edit, on the Claude API, Claude Platform on AWS, and Claude in Microsoft Foundry.